**I assumed one general scope would cover every call in the Zoom Virtual Agent API. Can I just request that and move on?**

That assumption doesn't match how the API is described. In the Zoom Virtual Agent API, scope names are defined per operation, and they are frequently granular. The Virtual Agent reference in the Zoom plugin for Claude, a partner-built plugin in the anthropics/knowledge-work-plugins repository, therefore advises checking the Zoom API Hub operation page for the exact scopes before implementation. The reference's endpoint tables list methods, paths, summaries and operation IDs but no scopes. An app that calls both `CreateArticle` and `GetZVATranscripts`, for example, should have the scopes for each operation looked up on that operation's own API Hub page.